The Figma and GitHub connectors give Claude direct access to the systems that a pattern consistency audit in Claude Cowork draws on. The audit finds existing uses of a design pattern before a new one is proposed. Figma's connector lets Claude search component libraries and shipped files for every instance of the pattern. GitHub's connector lets Claude find where the pattern is implemented in the product and who owns that surface. Each tool needs its own connector, and permissions and access remain under the user's control.